**Q: Materia AI: am I right that Thomson Reuters bought it, and that it's tied to CoCounsel?**

That's right on both points. Thomson Reuters acquired Materia AI, and Anthropic's case study on the company's use of Claude described the acquisition as recent. The case study said Materia AI would help drive Thomson Reuters' upcoming innovations by bringing agentic AI to CoCounsel, the Thomson Reuters AI platform, for Tax, Audit, and Accounting customers. This was stated as a future benefit at the time the case study was written.